**Q: I'm new to this. What are the actual steps in a basic RAG pipeline, start to finish?**

The Claude Academy course "Claude with Google Cloud's Vertex AI" builds a basic RAG (retrieval-augmented generation) flow in Python with five steps:

1. Chunk the text of your document by section.
2. Generate an embedding for each chunk. An embedding is an array of numbers that captures the chunk's semantic meaning.
3. Store the embeddings in a vector database, along with the text they represent.
4. Generate an embedding for the user's query.
5. Search the vector database for the chunks most relevant to that query.

Steps 1 to 3 work on the document, and steps 4 and 5 work on the user's question. These five steps cover the core workflow, though real-world applications may need refinements.